**Silent transfer failure: wrong organization or wrong session type**

When Claude Code moves no file to or from your MCP server's tool and reports nothing, consider who is signed in and how the session began. The signed-in account must be the one that has the connector, and a sign-in to a different organization blocks this experimental feature. Check it by entering `/status` at the prompt. The session must also be interactive, so relaunch if you started Claude Code with `claude -p`, which is print mode.